**Planning a long-lived Claude Managed Agents session that starts on one GitHub repo and picks up others as tickets come in. Is that workable?**

Not within a single session. In Claude Managed Agents (beta), the GitHub repositories you mount at session creation stay attached for the session's whole lifetime, and that set can't be changed afterward. A running session gives you two operations on its repositories: you can list the repository resources, and you can rotate the authorization token of each one. To work with a different set of repositories, create a new session that mounts them. If you already know which repositories the tickets will touch, put all of them in the `resources` array at creation. GitHub repositories are cached, so later sessions that use the same repository start faster.